**Diff lines that expose conversation content**

A line such as the following reproduces text from a recorded Claude API request:

```text
system[0] changed at char 53: "... Be concise." -> "... Be concise. Current time: 2026-09-02T15:04:05Z."
```

It helps locate an edit that invalidates `thinking` blocks on preserved-thinking models such as Claude Haiku 5.5, since it shows the site and first changed character. Because the quoted text comes from the captured conversation, a report containing it should not be passed around. These are the attribution lines of `prefix_diff.py`, the script that diffs consecutive request bodies.